# What a shared Claude chat snapshot contains

A shared chat in Claude is a snapshot: a record of the conversation fixed at the time of sharing. Four rules determine what a viewer finds in it.

The first concerns time. All messages sent before the chat was shared are included, and so are any artifacts. Later messages stay private until the owner opens the share dialog and clicks "Update shared chat."

The second concerns uploads. An attached file is not part of the snapshot and remains private. Team and Enterprise plans carry the one exception, because members of the sharer's organization may be able to open the chat's files and continue the chat on their own. If they continue it, they keep a copy of its files.

The third concerns MCP (Model Context Protocol) integrations. When a chat uses them, the raw data retrieved from MCP tool calls remains hidden in the snapshot, and the underlying tool call data stays private.

The fourth concerns Personal Finance in Claude. If Claude used the person's linked accounts, the snapshot shows the person's messages and Claude's responses, including any figures from those accounts. A chart or artifact that Claude made can appear as well, with its figures.

The rules separate what was fed into a conversation from the conversation itself. Files and raw tool data are kept out, apart from the Team and Enterprise exception for files, while messages, responses and artifacts are shown. An account figure that Claude wrote into a response is therefore visible to viewers.